**`exhausted` errors in Claude Managed Agents**

An `exhausted` error is a `session.error` event whose `retry_status` has the type `exhausted`. In Claude Managed Agents (beta), the field is named `retryStatus` in Java and PHP and `RetryStatus` in C# and Go. For a session with async tools, where the agent calls tools from scripts, these errors aren't all alike. Some are stops of the turn, while some end the scripts and aren't stops.